Mei, an editor, imported her export twice because her new laptop was short on disk space the first time and some attachments were skipped. Now she sees duplicate chats and two entries in her import list, and she wants to tidy up by removing one.

In Claude Desktop on third-party (3P), she should keep both entries under **Import history** in **Settings > Import & export**. Clicking **Remove** next to the first import deletes every session that it brought, which includes more than the copies without files. Clicking **Remove** next to the newer import deletes the copies that have the attached files, the ones she re-imported to get.

The duplicates are expected: a repeat import with **Import as my own** adds a second copy of each affected session, and the first copy stays.